The Helium 10 plugin for Claude includes two tools with inventory in their names: `get_fba_inventory_health_status` and `get_inventory_values`. They appear in the tool list on the plugin's Claude marketplace page, together with tools for keywords, ads, listings and profit and loss. The plugin gives access to Helium 10 data directly in Claude and requires an active Diamond plan.